# How `last_activity_date` is computed in List User Activity

The List User Activity endpoint, `GET /v1/organizations/analytics/users`, belongs to the Claude API's beta organization analytics group. It reports activity for each member of an organization on a Claude Enterprise plan and needs an API key with the `read:analytics` scope. A row in its response may carry `last_activity_date`, an optional string or null in YYYY-MM-DD form. The value is the most recent UTC day on which the user had any counted activity inside the requested window. While last-activity reporting is not enabled for the organization, the field is left out of the response altogether.

The window depends on the mode of the request. In single-day mode, the caller passes `date`, and `last_activity_date` equals that date. In date-range rollup mode, the window runs from `starting_date`, which is included, to `ending_date`, which is excluded, and the field holds the latest active day between them. It never shows a day before the window start, so it does not describe a person's history outside the requested range.

Filters narrow which days are eligible. When a request uses `filter[]`, only days that match the filter count. With `filter[]=rbac_group_id:{id}`, which scopes results to an RBAC (role-based access control) group, the field gives the last day the user was active while a member of that group. That definition agrees with the other metrics on the same row.

Grouping changes whose activity is measured. A row produced by `group_by[]` describes a group, and its `last_activity_date` is the latest day on which any member of that group was active. In single-day mode, that is again the requested `date`.